**My teammate's tool says "Always ask" and Claude prompts her in Slack. Mine says "Always ask" too, on a different tool, but Claude skips it completely. Is something broken?**

That's consistent with how Claude Tag treats personal connectors, the connectors on a member's own claude.ai account. In a Slack channel thread, the effect of **Always ask** depends on who chose it:

* **You set it:** Claude leaves the tool unused.
* **An Owner set it for the whole organization:** Claude asks the member before each use, in a prompt visible only to that member. This Owner setting used to be called **Needs approval**.

So a skipped tool matches an **Always ask** you picked yourself, and your teammate's prompts match one an Owner applied organization-wide.